**How does Claude work out where to send OAuth requests for an MCP server behind an MCP tunnel? Our Claude Enterprise sign-in fails and I'd like to understand why.**

By default, Claude takes the endpoint URLs from two metadata documents: the authorization server's metadata and the MCP server's `/.well-known/oauth-protected-resource`.

Two situations break that default. A private authorization server usually lists internal hostnames, and sign-in fails when it does. A public authorization server causes a failure when its source-IP allowlist blocks Anthropic's outbound IP addresses.

Either way, pick one of two methods. **Tunnel OAuth configuration** keeps the URLs in a connector setting and leaves the documents alone. **Split metadata** edits the documents so that they list one hostname for browsers and a tunnel hostname for Claude.